Automatic recovery checks for the Inference hooks circuit breaker (Claude Enterprise) end as soon as any Inference hooks setting is changed after a trip. Rotating the signing secret counts as such a change. From then on, Anthropic stops testing your AI security server and the breaker no longer resets on its own. To resume enforcement, fix the server and then turn **Enforce verdicts** back on.